No cleanup step is needed between marking a Claude API request for a customer to pay and measuring how many tokens it holds. The billing field can stay where it is, provided the counting call carries the beta header `user-profiles-billing-2026-10-01`. Under that header, `/v1/messages/count_tokens` takes the field without acting on it. The field in question is `billing_policy`, which belongs to Linked billing, a Claude Platform OAuth feature in beta for charging usage to customers' own Claude organizations.